An inline agent's capabilities in Claude Managed Agents (beta) derive from the session agent, the agent that the session runs. "Inline" means that a workflow, the program the session agent wrote, defined it. The model is the session agent's model. Tools, MCP servers and skills form a subset of the session agent's: the inline agent gets all of them, but the API doesn't guarantee that. Tools keep their permission policies, and MCP servers use the credentials the session resolves for them.